An infrastructure manager runs the same agent on two sandbox hosts and also in cloud environments. She halts all of that agent's sessions from the first host and wants to know whether the agent is now quiet everywhere. With openshell-policy, the reference in anthropics/claude-quickstarts for running Claude Managed Agents tools in NVIDIA OpenShell sandboxes, it is not.

A stop made with `agentpolicy stop` is an entry in one host's ledger, and it reaches only as far as that sandbox host: its ledger, and the sandboxes its gateway lists. The dispatcher on the second host is untouched. The same agent's sessions on cloud environments are untouched as well. At the Managed Agents API nothing is held, archived or revoked, so even a stop scoped to every session of an agent covers only the host where it was recorded.